**Decision guide: what to tell Claude when handing over work**

The illustrative demos on Anthropic's Claude product overview page, shown on "Opus High," suggest four questions to ask before delegating.

**Will the task repeat?** If so, say when. The demos tag recurring tasks "Now standing." One keeps a running action-item list after every meeting that week. Another runs on Mondays, pulling web, ad and channel numbers from Amplitude and Google BigQuery, flagging week-over-week moves above 10% and building a PowerPoint deck for review.

**Could the request mean two things?** In several demos Claude asks before starting: which of two headcount plans governs a budget roll, which of several CRM accounts with the same name is intended, or which quarter and audience a QBR should serve.

**Is there a standard to follow?** Name it. In the HR demos, Claude checks a job description against a leveling guide and adds an interview kit. Asked for an engagement survey readout in the "same shape as last wave," it uses the People readout skill to match that format. It also runs a merit analysis against budget and drafts compensation letters from a template.

**Will someone check the numbers?** The finance demos leave material for review. When re-phasing a budget in Excel, Claude flags each cell it changed. When reconciling regional actuals exports that arrive in different formats, it produces one summary with variances flagged. When working from an earnings transcript and 10-Q, it extracts guidance and KPIs and keeps the peer comps table in Excel behind the PowerPoint slide.